Enterprise Frontier Safeguards, abbreviated EFS, removes a Claude Console organization's ability to turn off Anthropic's Compliance API on its own. The reason is a dependency: Safety Cases and Access Transparency need the Compliance API. An organization that can't switch the API off is directed to its Anthropic account team or to Anthropic support at https://support.claude.com.